**Q: When a Zoom API request fails, do I get anything beyond the HTTP status? I think there's a JSON body with an error number in it.**

That's correct. As the common-errors reference in the partner-built Zoom plugin (Anthropic's `knowledge-work-plugins` repository) shows, a failed Zoom REST API call returns a JSON error response with two fields: a numeric `code`, which is Zoom's own error code, and a text `message`. The reference's example is:

```json
{
  "code": 300,
  "message": "Request Body should be a valid JSON object."
}
```

The reference also includes a table of common Zoom codes, pairing each with its HTTP status, cause and solution.